A property manager has a mixed errand: find a few local plumbers online, read their service pages, then fill in a contact form on the best one. His web toolkit has separate tools for searching, automating and signed-in work, and he is unsure which applies to which step.

The TinyFish plugin for Claude has a component for that choice, `tinyfish-web`. Its job is to pick the right TinyFish tool for a web task. The TinyFish listing says to use it when a request involves the live web, and names searching, reading pages, extracting data, filling forms, automating a site and working in a logged-in app. The plugin has separate components such as `tinyfish-research`, `tinyfish-automation` and `tinyfish-authenticated`. The manager's errand combines searching, reading pages and filling a form, all of which are on the `tinyfish-web` list.